**Q: When my MCP server returns an error I'd like to include lots of detail for debugging. Should I pack it all into the message text?**

Keep the message short and put the detail in `data`. The Model Context Protocol (MCP) 2026-07-28 `Error` object has three members:

```ts
interface Error {
  code: number;
  message: string;
  data?: unknown;
}
```

`code` is a required number giving the error type that occurred. `message` is a required string with a short description of the error, and it SHOULD be limited to a concise single sentence. `data` is optional, and its value is defined by the sender, so it can hold detailed error information or nested errors. This example keeps the explanation out of the message:

```json
{
  "code": -32601,
  "message": "Prompts not supported",
  "data": {
    "reason": "Server does not support the prompts capability"
  }
}
```